Claude models have reached general availability in Microsoft Foundry. According to the page for the webinar "Claude in Microsoft Foundry: Building agents for production", a team can reach the models there through the Microsoft relationship it already has. Three things run through Azure under this arrangement: billing, authentication, and commitment retirement. The webinar treats this availability as the starting point for moving Claude-powered agents into production on Azure.